**I'm new to the employment-legal plugin. What goes into the matter.md file it writes for each client matter?**

The matter-workspace skill of the employment-legal plugin, in Anthropic's claude-for-legal repository, has a template for `matter.md`. At the top sits a work-product header, which differs by role according to the plugin configuration. A title line and four fields come next:

```markdown
# Matter: [Client] — [short description]

**Slug:** [slug]
**Opened:** [YYYY-MM-DD]
**Status:** active
**Confidentiality:** [standard / heightened / clean-team]
```

Six sections follow: Parties (client and counterparty), Matter type, Key facts, Matter-specific overrides, Related matters and Notes on confidentiality. Key facts runs 2–5 sentences and covers what the matter is about, who the stakeholders are, what is at stake and what makes it different from the default playbook.